The ux-copy skill of Anthropic's Design plugin sets five principles for UX copy, the text in a product's interface. Clear means saying exactly what you mean, with no jargon or ambiguity. Concise means using the fewest words that convey the full meaning. Consistent means the same terms for the same things everywhere. Useful means every word should help the user accomplish their goal. Human means writing like a helpful person, not a robot.